**Why contracted rates may not show up in a Claude Code session**

A developer who places custom rates in user, project or local settings, passes them with `--settings`, or writes them to the Windows HKCU registry will find that Claude Code disregards them. A session using server-managed settings also shows list price at first, until its own settings fetch confirms the value. Both behaviors belong to `modelPricing` (v2.1.242 or later), a key that an organization must deliver by server-managed settings, MDM policy, `managed-settings.json` or a policy helper.